Enterprise Frontier Safeguards, a beta usually shortened to EFS, is turned on one workspace at a time in the Claude Console. On Claude Platform, a workspace with EFS on has every request covered, whichever model the request goes to. A company that wants EFS for only part of its traffic therefore puts that traffic in separate workspaces and turns EFS on only in those. The Default Workspace is excluded: it can't use EFS.